**Claude for M365 data layout on Windows**

The Claude for M365 data store on Windows is divided by signed-in Office account. Inside the webview2 folder there is one folder for each account. Each account folder contains an IndexedDB folder named after the add-in's address and a Local Storage folder. The local storage is a single database for the entire browser profile, shared by every address instead of being kept per address, and this is the main difference from macOS.